Every time someone on Chiara's team leaves Claude tending a pull request, they retype the same explanation of which checks count and how the test suite is run. As tech lead, she wants that written down once.

Claude Code lets a repository hold instructions for watches, the ongoing work that Claude does on a pull request after `/ship`'s review or when you type `/steward`. Chiara saves them in the repository's top folder at:

```text
.claude/skills/steward/SKILL.md
```

PR Steward, the agent that an organization sets up, reads the same file.

Three limits apply. Claude can skip a line that installs or downloads something. The file doesn't alter what Claude Code blocks during a watch. And if Chiara adds or edits the file herself while a watch is running, that watch ends, so she makes her changes when none is active.